Nkechi, an engineering manager at a publishing platform, read about a setting in a recent Claude Code release and asked her administrator to turn it on for everyone. The developers' laptops already had that release. Still, adding the setting to the central configuration made the server fail at startup.

The laptops' version was not the one that mattered. The Claude apps gateway validates each managed policy's `code` or `cli` block in `gateway.yaml` against the settings schema bundled with the gateway's own installed version. A top-level key introduced by a newer Claude Code release is unknown to an older gateway, and an unrecognized top-level key fails boot with an error naming it.

The administrator therefore upgrades the gateway first and adds the new key afterward. Before rolling the new policy out to the whole team, they smoke-test it on one client.